A freelance web developer wants design guidance for her AI agent when she builds a bakery's website. She also uses the agent for database scripts, and she doesn't want advice about fonts taking up context then.

Anthropic's frontend design skill fits this case. It is an Agent Skill, a folder of instructions and resources that an agent loads on demand, and it provides specialized guidance on typography, color theory and animation. It activates only when building web interfaces.

The mechanism is progressive disclosure. At runtime only a skill's metadata, its name and description, is shown to the model, and the full instructions load when the skill is relevant. During her database work the design guidance stays out of context. Anthropic uses this skill as its example of what adding a single skill does to a general agent architecture.